"Bound to a different conversation" is the 400 error that the Messages API returns by default when a Claude Sonnet 5.6 request fails the prefix check. That check runs whenever a thinking block is sent back, and it confirms that everything ahead of the block is unchanged. Three parts of the request are covered: the system prompt, the tools, and each earlier message.